After `/clear` or `/resume` in Claude Code, a plan approval for an agent teammate has to be sent again. A related effect is that asks are refused for any teammate still running after its team lead is gone. Both follow from a check added on November 12, 2026, in version 2.1.323, which confirms that requests originate with the lead. The check applies to split-pane agent teammates.